For issues, a Claude user working on QA has the tools `create-issue` and `get-issue-details`. Test scenarios and user stories are matched by `create-test-scenario` and `create-user-story`, while executions are matched by `fetch-execution-report` and `get-execution-history`. Two more names in the same list are `get-api-operation-detail` and `compare-perf-to-baseline`. All eight tools appear in the Claude marketplace listing for TestChimp MCP.